# Troubleshooting: new permission prompts after updating to Claude Code 2.1.325

Claude Code 2.1.325, released on November 13, 2026, made several actions ask first or wait for approval. Run `claude --version` to confirm the installed version, then match the symptom.

**Bash commands prompt even though the sandbox is on.**
The release moved sandboxed Bash commands onto the normal permission flow by default. Set `sandbox.autoAllowBashIfSandboxed: true` to keep them running without prompts. If managed settings turn the sandbox on, that value has to be set in the highest-ranking managed source.

**A read-only git command asks for approval.**
Check which repository the command targets. Version 2.1.325 made read-only git commands ask first in a repository that is neither the project's own nor one you trusted. Name the repository with the `--add-dir` flag to remove the prompts. The `additionalDirectories` setting does not have this effect.

**A scheduled task or `/loop` stops before running a skill.**
Look at what the skill declares. The release made scheduled tasks and `/loop` ask before running any skill that declares `allowed-tools` or hooks. Add `Skill(name)`, with the skill's name in the parentheses, to `permissions.allow` so that it runs unattended.

**"Always allow" no longer offers the rule it used to, and a scheduled task is waiting.**
This symptom belongs to Desktop, IDE and SDK hosts. Version 2.1.325 changed "Always allow" there so that a rule alone is offered only when saving it would allow the same command again. A scheduled task that depended on such a rule can wait for you to answer.